A market researcher complains that her team's AI assistant stops after one round of searching, even when the first results are too general to be useful.

The illustrative single-agent research example in Anthropic's guide "Building Effective AI Agents" shows a different pattern. Once the first results arrive, Claude uses the think tool, a step for deeper analysis, and notices that the web search gave broad trends but lacked specifics on engineering team preferences. It then runs a refined web search on engineering-specific adoption and targeted SQL queries linking tool rollout periods to productivity changes.

Claude calls the think tool again to cross-reference implementation timelines with performance data while accounting for external factors. When writing the consolidated results, it relies on extended context capabilities to keep the full conversation context.